**Update the profile ID in config after going through setup?**

*Our service sends a profile ID that Anthropic approved for our whole application under Enterprise Frontier Safeguards. After we went through setup, a different profile appeared. Should I open a change to swap the ID?*

Leave the configuration as it is. A user profile that already has whole-application approval for Enterprise Frontier Safeguards (EFS) stays in use, even if setup creates another one.

On this Claude Platform path, you need exactly one thing from the profile step: one user profile that's approved for your whole application. You have it already. Continue sending its ID in the `anthropic-user-profile-id` header on every request, through the workspace with EFS on, and use the profile only with the key and bucket that you hold.